The "SEARCH & ACCESS" checklist in the earnings-analysis skill of Anthropic's financial-services repository must be completed before Step 3 (Extract Key Metrics). It requires that Claude searched for "latest earnings" rather than assuming from the current date, accessed and read the actual press release, opened the actual earnings call transcript and verified its date, and confirmed by checking dates that the quarter is the most recent. Two items concern data in hand: full financial results (revenue, EPS, margins, etc.) from the actual release, and pre-earnings consensus estimates with the date they were sourced as of.